**Q: We let users pick a different Claude model halfway through a chat. Will old reasoning it can't read crash the request or cost us money?**

Under preserved thinking, each thinking block's `signature` records the model that produced it, and a model check decides whether the current model can read the block. If it can't, the response carries `model_binding_mismatch` entries. Those entries are unbilled, and no test to date has seen them cause a 400. They are an expected result of the switch, not a sign that your code mangled the transcript. The real cost is the reasoning itself: the new model continues without those earlier blocks. Track these entries separately from `prefix_binding_mismatch`, which is the signal for history edits.